Busisiwe Fraser is preparing a sales demo of Zoom Cobrowse. To save time she gave both browser windows the same generic kind of user, and now the second window won't join the session properly.

The Cobrowse runbook in the partner-built Zoom plugin (anthropics/knowledge-work-plugins) predicts exactly this: "If your demo only has one generic role, expect broken join behavior." Zoom Cobrowse is built on a two-role model, and each role has its own job:

- The customer role, `role_type=1`, starts the session.
- The agent role, `role_type=2`, joins the session.

To repair the demo, Busisiwe needs one side set up as the customer with `role_type=1` and the other as the agent with `role_type=2`. Confirming this split is the first of the runbook's preflight steps.